**A conversation about the two "system" documents of Claude Fable 5**

Priya had been asked to summarize how Anthropic assessed Claude Fable 5 for safety, and she brought her draft to Tom.

"I opened the Claude Fable 5 system prompt and found no evaluation results in it," she said.

"You opened the wrong document," Tom answered. "The names are alike, but a system prompt and a system card are separate publications. The prompt is what Claude Fable 5 uses on claude.ai and in the Claude apps. The card is a report."

"A report on what?"

"Safety evaluations and deployment decisions. It lives at https://www.anthropic.com/claude-fable-5-mythos-5-system-card."

Priya pointed at the address. "Why is Mythos in there?"

"One card covers both Claude Fable 5 and Claude Mythos 5. Claude Mythos 5 shares the specifications and pricing of Claude Fable 5, but it is offered separately for defensive cybersecurity workflows, and only organizations verified through Anthropic's verification programs, such as the Cyber Verification Program, can get it."

"Then is the prompt of any use to me?"

"It answers a different question: which system prompt Claude Fable 5 runs with when someone talks to it on claude.ai or in a Claude app. If you mention it, name those products."

"How should I link to it? I reached it by scrolling."

"Start from the system prompts overview in the Claude Platform release notes, platform.claude.com/docs/en/release-notes/system-prompts/overview. Claude Fable 5 has an entry of its own there, so add `#claude-fable-5` to the address and your reader lands on it."

Priya rewrote her summary around the system card and moved the system prompt link to a footnote about claude.ai.